# Rollout checklist for managing Claude Code in the terminal from the Enterprise Admin Console

1. **Restrict who edits the settings.** Give the Owner role, and other access to the **Desktop 3P** pages, the **Claude Code** page or groups' policies, only to people you trust to run programs on developers' computers. **AWS profile name**, **AWS config directory**, **GCP credentials file path**, **Helper script**, **OTLP headers helper script**, and the JSON keys `hooks` and `statusLine` can each run a command there, sometimes without asking.

2. **Prepare former gateway users.** A developer who sees `Claude Code still uses the gateway at` should run `claude auth logout` and sign in to the organization again. When their own settings have `forceLoginMethod` set to `gateway`, that key and `forceLoginGatewayUrl` must be removed beforehand.

3. **Know the reach of `forceLoginOrgUUID`.** Its check happens on the developer's machine and isn't a security boundary. It never checks the organization of a saved Claude Console key or an Anthropic profile. Unless you also require the sign-in, both work on the Anthropic API, and the saved key works at a developer-set `ANTHROPIC_BASE_URL`.

4. **Test `claude mcp` commands.** They can use a stale stored copy of your settings. Where the managed settings name your organization, they can ignore your `allowedMcpServers` list, so `claude mcp add` may refuse a listed local server while **Allow local MCP servers** is off. `enforceAnthropicSignIn` in the computer's managed settings makes them download settings first, but don't set it where Claude Desktop also runs on your provider.

5. **Review read restrictions.** A developer's `sandbox.filesystem.allowRead` lets sandboxed commands read paths that you deny with `sandbox.filesystem.denyRead`, `Read` deny rules or **Block reads outside working directories**. Claude's file tools continue to follow the last two.